Nested or complex data, lists that scroll or can be searched, visual previews and live updates all go beyond elicitation, in which a Model Context Protocol (MCP) server sends a flat JSON schema and the host shows a native form. A tool with any of those needs should move up to UI widgets rendered in chat, which the `build-mcp-app` skill covers. That escalation advice is given by `build-mcp-server`, its sibling skill in Anthropic's mcp-server-dev plugin.